**An abandoned bid that resumes after a top-up**

A construction estimator prices several bids in one agent session. The session hits its spending cap, and a manager decides to drop one bid and presses halt. Later someone adds funds, and the dropped bid starts working again.

The bids are dynamic workflow runs in a multiagent Claude Managed Agents session, and the halt button sends `user.interrupt`. At the budget cap, that interrupt ends no open run, because the budget has already paused the runs. With all threads paused at the cap, the event is accepted and ignored, and it never appears in the event list. Each run stays paused after its `workflow_run.status_idle` event. An accepted budget update resumes the paused work automatically, and each run then emits `workflow_run.status_running`. While the session's `stop_reason` is `budget_reached`, the estimator should not mark a bid as ended on the strength of an interrupt.